**One of our admins removed a connector last week. I figured I could still fetch its record by ID and see it marked as disabled. Is that how it works?**

It doesn't work that way. For a connector the organization has removed, the Claude API's Get Connector endpoint (`GET /v1/organizations/connectors/{connector_id}`) returns `404`, with no Connector object to inspect. The `enabled` field describes something different: it is false exactly when `tool_policies` has a `*` entry of `blocked`. Be careful when treating a `404` as proof of removal, since a request missing the beta header `anthropic-beta: ce-connectors-2026-09-16` also returns `404`. This endpoint is in the beta Connectors API, available to Claude Enterprise organizations only.